# Questions about reading advisor results in Claude Code

These answers cover the advisor tool in Claude Code, a deprecated feature that turns off in January 2027. Through it, a main model such as Opus 4.8 consults a second, typically stronger model.

**How do I know that a consultation is happening?**
An `Advising` line naming the advisor model appears in the transcript while the call runs. Once the result returns, the line reports whether the advisor gave guidance.

**Where is the advice?**
A Reviewed result confirms that the advisor has gone through the conversation. Press `Ctrl+O` to read the guidance when the advisor returned it in readable form.

**How does a refusal differ from a failure?**
`Advisor declined to advise on this request` means that the advisor declined, and `Ctrl+O` shows its reason if it gave one. `Advisor unavailable (<error_code>)` means that the call failed, and the placeholder holds the code that the call returned.

**Does the advisor work behind our LLM gateway?**
For a gateway configured with `ANTHROPIC_BASE_URL`, that depends on whether the gateway forwards the request intact to the Anthropic API.

**Why did Claude not do what the advisor said?**
Claude generally follows the guidance but doesn't treat it as unconditional. If the advisor recommends a step that fails when tried, or makes a claim that the file contents contradict, Claude surfaces the conflict and adapts to its own evidence.

**Can I show the advisor only part of the session?**
No. The advisor always receives the full conversation, including every tool call and result, and Claude controls the timing of calls. For more control or a different configuration, consider subagents, which take on a delegated subtask, or `opusplan`, which runs the stronger model during plan mode.